**Our router sends requests to Haiku or Opus depending on the task. How do we get thinking retention that doesn't depend on which one was picked?**

Include the `clear_thinking_20251015` strategy in your requests and set `keep` explicitly. This strategy is part of context editing on the Claude API (beta, header `context-management-2025-06-27`), manages `thinking` blocks from earlier assistant turns, and overrides the per-model default for preserving them.

Without it, the default varies by model class. Claude Opus 4.6, for example, keeps all prior thinking, while Claude Haiku 4.5 keeps thinking only for the turn in progress. A router that leaves the strategy out therefore gets different retention depending on where a request lands. Code that runs across multiple model classes should state its `keep` value instead of relying on those defaults.